**Which base URL and credentials for Admin API calls when Claude is accessed through AWS or Google Cloud?**

Use the cloud platform's own for both. This holds on Claude Platform on AWS and on Claude Models on Google Cloud (Anthropic managed).

- **Base URL:** send the request to the platform's base URL. On Claude Models on Google Cloud (Anthropic managed), that is the organization-level base URL.
- **Credentials:** authenticate with the platform's credentials. They replace the standard Admin API options, which are a Console Admin API key (`sk-ant-admin...`), an `org:admin` access token, or an organization-scoped personal or service account key.

Each platform also offers only a subset of the Admin API. Both include the workspace endpoints on `/v1/organizations/workspaces`, so confirm any other endpoint is offered on your platform before depending on it.